Readers of a price target need to see what could drive the stock and what could move it away from the target. Catalysts are therefore listed with timing and supporting points, such as an illustrative "New Product Launch (Q2 2025)". Risks fall into downside and upside groups, and each shows a low, medium or high probability plus an estimated percentage impact, such as "Macro Slowdown (Medium probability, -20% impact)". Both lists belong to the Step 6 recommendation template in Task 3 of Anthropic's initiating-coverage skill, in the anthropics/financial-services repository.